Working from a hotel with flaky Wi-Fi, a consultant named Priya tries to set up Claude Code against Amazon Bedrock. On her first attempt the credential check fails with a short message. On her second she gets further, but one model in the list is labeled `unreachable` with no explanation.

Both symptoms can trace back to stalled AWS requests in Claude Code's Bedrock setup wizard. On the credential verification step, a single request can hit its own per-request timeout, separate from the step's 60-second default limit, and show:

```text
A request to AWS timed out. Check your network and proxy settings, then try again.
```

The model pin step reports the same timeouts differently. It displays neither that message nor the longer `Timed out after 60s waiting for AWS` one, and marks the model as `unreachable` instead. Priya should check her network and proxy settings, then try again.